No long-lived secret in the repository settings: that is the goal of a developer whose knitting-pattern catalog calls the Claude API from GitHub Actions. She needs the job to prove its own identity on each run.

Workload Identity Federation (WIF) does this by exchanging a GitHub-signed JSON Web Token (JWT) for a short-lived Anthropic access token. GitHub issues that JWT only to jobs that request it, so the workflow grants these permissions:

```yaml
permissions:
  id-token: write
  contents: read
```

Before her script runs, a step fetches the JWT with the audience `https://api.anthropic.com`:

```yaml
- name: Fetch GitHub OIDC token
  run: |
    curl -sS -H "Authorization: Bearer $ACTIONS_ID_TOKEN_REQUEST_TOKEN" \
      "$ACTIONS_ID_TOKEN_REQUEST_URL&audience=https://api.anthropic.com" \
      | jq -r .value > "$ANTHROPIC_IDENTITY_TOKEN_FILE"
```

The runner supplies both `ACTIONS_ID_TOKEN_REQUEST_*` variables. She sets `ANTHROPIC_IDENTITY_TOKEN_FILE` herself in the job's `env`, for example to `/tmp/gha-jwt`. `jq` pulls the JWT out of the response's `value` field, and the Anthropic SDK reads it from that file.